Limiting a Claude Agent SDK main agent to a few chosen skills, allowing every one, or switching them all off is done with a single setting. Give it a list of skill names for a subset, `"all"` for everything, or `[]` for none. That setting is the `skills` option of `query()`, available in both Python and TypeScript. If the call also defines a `tools` list, put `"Skill"` in it so that Claude is able to invoke the permitted skills.